Kwame runs the backend for a language school's lesson-material search. After he added a step in which Claude reorders the search hits, teachers found better material at the top, but pages loaded more slowly and the API bill rose. He wonders whether something is misconfigured.

These effects are the expected trade-offs of re-ranking, as laid out in the Claude Academy course on Claude with Google Cloud's Vertex AI. Re-ranking passes the merged results of a vector and BM25 keyword search through an LLM such as Claude. Accuracy improves because the LLM can understand context and intent better than pure similarity scores. Latency increases because the application must wait for an additional LLM call to complete. Cost rises because each search now requires an LLM API call. Having Claude return only document IDs, not full text, makes the step much faster.